**Why did my model switch carry over to new sessions?**

*I assumed `/model` in Claude Code was temporary, but my next session started on the model I'd picked. How do I switch just once?*

`/model [model]` switches the AI model and also saves it as your default for new sessions, which explains what you saw. For a one-session change, run `/model` with no argument to open the picker, move to the row you want, and press `s`. That switches for the current session only.

For models that support it, the left and right arrows adjust the effort level, meaning how much reasoning the model applies. One exception to saving: in non-interactive mode with `-p` (v2.1.205 or later), the model argument isn't saved as your default.